The contracts manager at a scheduling-kiosk maker asks to be copied on the confirmation when engineering accepts an agreement in the Claude Console. The engineer was planning to forward it by hand from the founder's inbox.

The agreement is Anthropic's Business Associate Agreement (BAA), which an administrator accepts to enable HIPAA readiness on Claude Platform on AWS. On acceptance, Anthropic emails a record to the address entered during account setup. A copy can go to one more address, provided that it is in the same domain as the setup address and is entered before accepting. The engineer therefore adds the contracts manager's company address first and accepts second.

Two exceptions apply. A second address can't be added if the account setup address uses a public email provider. If any workspace has a customer-managed encryption key, Anthropic might not email the record at all.